**My key reads Claude Tag channel settings just fine, but the moment I try to change one I get `api_key_scope_missing`. Why would the same key work for one call and not the other?**

The two calls need different scopes. In the Claude Tag API, a beta API for organizations on a Claude Enterprise plan, `api_key_scope_missing` means the key lacks the scope for that request. `GET` requests need `read:claude_tag`, while `POST` and `DELETE` requests need `write:claude_tag`. Changing a setting is a `POST`, so use a key with the write scope.

Only your organization's primary owner can create a key, in **Organization settings > API**. Limit who holds one with `write:claude_tag`, because it can also change credentials and network access, and delete a channel's data.